**Timeline of one in-client authorization, seen from the server session**

The Zoom plugin's In-Client OAuth with PKCE example, in the zoom-apps-sdk skill of Anthropic's knowledge-work-plugins repository, can be read as a sequence of changes to the backend session. PKCE here means a secret code verifier and a challenge hashed from it; the state is a random value checked later.

**First.** The frontend attaches `zoomSdk.addEventListener('onAuthorized', ...)`. The example places this step BEFORE the call to `zoomSdk.authorize()`.

**Second.** A `GET /api/auth/challenge` request arrives. The session now holds the code verifier and the state. The verifier remains server-side only, and the response carries just `{ codeChallenge, state }`.

**Third.** The frontend calls `zoomSdk.authorize({ codeChallenge, state })`, and Zoom displays an "Authorize" popup to the user.

**Fourth.** The user clicks "Allow". The `onAuthorized` event fires with `{ code, state }`, and the listener posts both as JSON to `POST /api/auth/token`.

**Fifth.** If the exchange with Zoom succeeds, the session gains the tokens:

```javascript
req.session.tokens = {
  access_token: tokenResponse.data.access_token,
  refresh_token: tokenResponse.data.refresh_token,
  expires_at: Date.now() + (tokenResponse.data.expires_in * 1000)
};
```

A comment in the code says that tokens should be stored securely, in a session, Redis or a database.

**Sixth.** The backend deletes `codeVerifier` and `state` from the session and replies `{ success: true }`. Should the exchange fail instead, the endpoint responds with HTTP 500 and the error 'Token exchange failed'.